A freight broker looking for new shippers notices that a promising company on her prospect list has no phone number. She would rather see a blank than dial a number that was made up, and she has the same concern about claims regarding her competitors.

The grow-pipeline skill in Anthropic's small-business plugin sets this as a rule that must hold: "No fabricated email address, phone number, or competitor fact enters the chain at any step." The chain is the skill's four-step run: a market read, the prospect list from `lead-finder`, the messages from `outreach-composer`, and the CRM log from `crm-autopilot`. The rule applies to all four. Related instructions support it: the market read labels observed facts and inferences separately, and contacts that were inferred are marked as inferred on the list.